Real work with AI seldom draws on just one skill. The same task can require deciding what AI handles, explaining what is needed, checking what comes back, or owning the result, and usually it requires more than one of these. Claude Academy's AI Fluency for Builders course labels those skills Delegation, Description, Discernment, and Diligence, the competencies of the 4D Framework for AI Fluency.